**Worked example: planning a streaming, tool-using app on Anthropic Python SDK 2.25.0**

A developer is building a Python app that streams long responses, defines one custom tool, and calls an MCP server whose tools return screenshots. She pins version 2.25.0 (2026-12-22) and works through each requirement.

*The custom tool.* Her input schema is a plain map. Version 2.21.0 (2026-12-14) began accepting a plain map for a custom tool's input schema, so she passes it directly. That release also put the refusal category on the client's OpenTelemetry spans, which she reads in her traces.

*The screenshots.* Images in MCP tool results arrived in 2.23.0 (2026-12-18). She sends the `mcp-client-2026-11-21` beta header and drops the earlier MCP beta header. Because `mcp_tool_result` content items in the beta types can be text blocks or image blocks, her loop checks the type of every item.

*MCP errors.* Her handler recognizes `mcp_server_name_invalid` (2.21.0) and `organization_mcp_servers_disabled` (2.23.0). She also lists the other codes from that period: `organization_media_urls_disabled` and `schema_compilation_rate_limit_exceeded` (2.23.0), and `cmek_not_approved` for message creation (2.24.0).

*Long responses.* To continue a response that stopped at a limit, she sends the `resumption-2026-10-08` beta and enables `resumption`. She sets `server_timeout_minutes` to control how long the server works on each request. Version 2.25.0 also added `BetaAutoResumeMiddleware` and let threads resume a turn from its token.

*The stream handler.* Streaming in 2.25.0 handles incomplete blocks and replayed output. With `resumption` enabled, a block that was cut off shows up in the beta `content_block_stop` event as a `BetaIncompleteContentBlock`, so she tests for it:

```python
if isinstance(event.content_block, BetaIncompleteContentBlock):
    mark_as_cut_off(event)  # her own helper
```